**Where state lives when Claude runs code**

A file written by the Claude API's code execution tool sits in a container, the sandbox that Anthropic runs for the tool. Two boundaries determine who can read that file later.

The first lies between requests, and the container ID crosses it. In the Python SDK, the ID is at `.container.id` on a response and goes into the `container` parameter of the next call:

```python
client = anthropic.Anthropic()
tools = [{"type": "code_execution_20250825", "name": "code_execution"}]

response1 = client.messages.create(
    model="claude-opus-5-6",
    max_tokens=4096,
    messages=[{"role": "user", "content": "Write a file with a random number and save it to '/tmp/number.txt'"}],
    tools=tools,
)
response2 = client.messages.create(
    container=response1.container.id,
    model="claude-opus-5-6",
    max_tokens=4096,
    messages=[{"role": "user", "content": "Read the number from '/tmp/number.txt' and calculate its square"}],
    tools=tools,
)
```

The second call sends one new user message and no history, yet `/tmp/number.txt` is readable because the container is the same. Reuse ends 30 days after the container's creation, and a request naming an expired container returns an error.

The second boundary lies between machines. An application that also supplies its own code-running tool, such as a Bash tool or a custom REPL, places Claude in a multicomputer environment: Anthropic's container on one side, a developer-controlled environment on the other. Models that support the tool, `claude-opus-5-6` included, can sometimes pick the wrong tool there or behave as though both sides share state.

System prompt instructions are the remedy. They should say that variables, files and state do NOT carry over between environments, and that any result needed on the other side must be written explicitly into the following tool call. They should also assign roles: `code_execution` handles general-purpose computation in the sandbox, and the client tool handles the user's local system, files or data.